Windsor.ai for E-commerce is a plugin listed in the Claude marketplace. It lets a user report on and update online stores, marketplaces and shopping feeds from Claude, working through Windsor.ai. Its listing names six platforms: Shopify, Amazon Seller Central, WooCommerce, BigCommerce, Klaviyo and Google Merchant Center. The plugin covers both reading results from these platforms and updating them.